**Q: How does an MCP server know whether I want suggestions for a prompt or for a URI template?**

The `ref` field of your `completion/complete` request tells it. The Model Context Protocol (MCP) 2026-07-28 specification supports two reference types. The first, `ref/prompt` (a `PromptReference`), points to a prompt by its name:

```json
{"type": "ref/prompt", "name": "code_review"}
```

The second, `ref/resource` (a `ResourceTemplateReference`), points to a resource through `uri`, which holds either a URI or a URI template:

```json
{"type": "ref/resource", "uri": "file:///{path}"}
```

So the `type` decides the companion field: prompts go with `name`, and resources go with `uri`.